**Why are `location`, `project_id` and `kms_key_name` null on my bucket?**

The region may not have confirmed the bucket yet, since all three fields stay `null` until it does. This applies to Google-managed project data controls, the Claude API beta for Claude on Google Cloud's Agent Platform. In an enabled `storage` control, `buckets` maps each region code to a Cloud Storage bucket object and skips regions that have none.

Each object has `bucket_name`, `project_number`, `location` (as Cloud Storage reports it), `project_id` (the ID of the project holding the bucket) and `kms_key_name` (the resource name of the Cloud KMS key that encrypts objects by default). `kms_key_name` has a second reason to be `null`: the bucket has no default key.